**Deny list for writes under `/v1/organizations/telemetry_destinations`**

Six `aws-external-anthropic` actions cover the write routes for telemetry destinations on Claude Platform on AWS, and blocking every such route means denying all six:

```text
CreateAccountTelemetryDestination
UpdateAccountTelemetryDestination
DeleteAccountTelemetryDestination
TestAccountTelemetryDestination
AddTelemetryDestinationWorkspace
RemoveTelemetryDestinationWorkspace
```

An IAM policy that denies only `aws-external-anthropic:Create*`, `Update*`, or `Delete*` is incomplete, since it still allows adding workspaces to a destination and removing them.